**How do I let a Claude Desktop SSH session on a remote Mac reach other devices on that Mac's network? Can I allow it just for Claude?**

The fix is not limited to Claude. Ask an administrator of the remote Mac to add the network to the Mac's allowed local networks, then restart the Mac. After that, every program on that Mac can reach the network, not only your Claude Desktop SSH session, so the administrator should know that before making the change. The setting needs macOS 15.5 or later on the remote Mac.

This addresses the case where macOS blocks the session from the local network and commands fail with `No route to host` while working over `ssh` in a terminal. Apple's technote TN3179 on local network privacy covers the setting.